Anyone looking for a short product session on Claude, with a choice of when to attend, can pick from multiple dates and times on a sign-up form. Each session lasts an hour and a half. Anthropic offers it together with Tenex under the name Virtual Claude Workshop.